**A Claude API response contains a field that isn't on the Rust `Message` struct. How do I read it?**

Convert the response to JSON and look the field up by name. The Anthropic Rust SDK (beta) supports this for response fields that it has no type for. Add the `serde_json` crate first:

```bash
cargo add serde_json
```

Then pass the message to `serde_json::to_value()` and index the result:

```rust
let message = client.messages().create(params).await?;
let fields = serde_json::to_value(&message)?;
println!("{}", fields["new_field"]);
```

`"new_field"` stands in for the name you are after. If the response has no field by that name, the lookup yields null, so check for null before relying on the value.